Before porting an invoice reader or a photo captioner to Amazon Bedrock's `bedrock-runtime` endpoint, check how it delivers images and documents to Claude. Code that passes a link to the file depends on URL sources, and code that references uploaded files depends on the Files API. Neither input source is supported on that endpoint, so both patterns need to change.